A graduate student wants cited answers from a stack of research reports in PDF form. Before uploading anything to a new service, he has three ordinary questions: how does he log in, what happens to the files, and will they be used to train a model?

CiteLLM, a connector in the Claude marketplace that attaches page-and-passage citations to Claude's answers about PDFs, addresses all three in its listing. Sign-in is done with Google. On storage, CiteLLM states that PDFs are "private and temporary by default." On training, it says the PDFs are never used for that.

These are CiteLLM's own statements about its service. The student should note the wording: privacy and temporary storage are described as the default, while the statement about training is given as "never."